**Finding a first task in the Model Context Protocol project**

Someone who wants to help with the Model Context Protocol (MCP) but has no task in mind can search the project's issues for two labels, `good-first-issue` and `help-wanted`. To meet the community, that person can sign on to Discord and GitHub Discussions or sit in on working group meetings. The Contributing Guide, found at modelcontextprotocol.io/community/contributing, is recommended reading at the outset. This starting advice comes from the MCP Contributor Ladder, SEP-2148, a Final process proposal dated 2026-01-15.